Preserved thinking's prefix check confirms that the conversation ahead of a replayed `thinking` block (reasoning a Claude model produced on an earlier turn) has not been edited. The Claude API enforces this check on every account for four models: Claude Fable 5.2, Claude Mythos 5.2, Claude Opus 5.6 and Claude Sonnet 5.6. One caveat concerns the evidence: for Claude Opus 5.6 and Claude Sonnet 5.6, the every-account enforcement is stated behavior that has not yet been observed directly.